US-only inference (data residency) carries a 1.1× cost multiplier, and release 0.3.239 of the Claude Agent SDK for TypeScript started reflecting it in reported costs. The trigger is a response that reports this value:

```ts
inference_geo: "us"
```

Two fields took on the multiplier under that condition: the overall `total_cost_usd` and the per-model `modelUsage.costUSD`.